A business analyst is building a monthly dashboard of agent hours and queue results from Zoom Contact Center and wonders how many permissions her data pipeline needs. One classic OAuth scope covers the historical reporting APIs: `contact_center_report:read:admin`, according to `classic-scopes.md` in the Zoom plugin for Claude.

Its dataset APIs list historical data for engagement, disposition, queue performance, flow performance, agent performance, agent timecard and outbound dialer performance; one example is List historical agent timecard dataset data. Its report APIs include List historical queue reports, List historical detail reports, List historical queue's agents reports, List historical agent reports by queue, List agent leg reports, List agent's status history reports and List agent's time sheet reports. For her dashboard, she can request this scope and call List agent's time sheet reports for hours and List historical queue performance dataset data for queue results.